**Design note: who secures what in MCP Tunnels**

MCP Tunnels, in private beta, links Claude to MCP servers in a customer's private network through Cloudflare's Tunnel service and a customer-deployed MCP Gateway. Its security rests on three independent layers and on duties divided between Anthropic and the customer.

**The layers.** Outermost is mutual TLS (mTLS) between Anthropic and Cloudflare, with IP validation. Inside it, an inner TLS layer encrypts payloads end-to-end from Anthropic's backend to the customer's gateway, and it is designed so that Cloudflare cannot read MCP payloads. The third layer is OAuth authentication on each MCP server.

**Anthropic's side.** Anthropic ensures that only Anthropic can access tunnels, and that Claude sends requests only to tunnels owned by the customer's organization. It also validates the customer's CA (certificate authority) certificate before connecting to the gateway.

**The customer's side.** The OAuth layer depends on the customer, who must configure the MCP servers to use OAuth authentication as the MCP spec describes. The customer also follows Anthropic's current and subsequent guidance, secures the tunnel token and TLS private keys, limits access to gateway hosts and MCP servers to appropriate personnel, and notifies Anthropic of a suspected compromise.

**The credential risk.** An attacker who holds the tunnel token together with either one of the customer's TLS private keys could impersonate the gateway and read MCP request payloads. Those payloads include OAuth tokens. The token and keys therefore need protection according to the organization's security requirements, including file permissions, encryption at rest, and secrets management.